The 10-minute wait in Enterprise Frontier Safeguards (EFS, in beta) customer-owned storage begins once new objects have shown up in your bucket. It exists because Anthropic's servers don't all pick up a workspace's storage change at the same moment. Until the wait ends, send only test requests, since the workspace's Sealed Safety Data might go to Anthropic-managed storage. For a bucket that another workspace already writes to, new objects don't prove that your change took effect; ask your Anthropic account team before real traffic starts.